The connection timed out while a sports league's developer was removing a finished tournament's workspace, a Claude Enterprise project in the new projects experience. A follow-up lookup returned 404, and the dashboard marked the project as removed. That conclusion may be premature.

A 200 from the Compliance API's Delete project endpoint means the project is gone. When the last delete call returned anything else, the check is Get project details, called with a key that has the `read:compliance_user_data` scope and covers the project's organization.

If the project comes back, it is not deleted yet. A 404 usually means it is gone, but only when a read such as List projects returned the project just before the delete. A 403, or any other 404, does not show whether the project is gone. The dashboard should read the project before deleting and keep an "unknown" state for those cases.